Entries in `resources` map one-to-one to mounted files in a Claude Managed Agents (beta) session, up to a maximum of 500 files per session. Each entry carries its own `file_id` and `mount_path`, and the path may be nested, with parent directories created automatically. A Python example:

```python
resources = [
    {"type": "file", "file_id": "file_abc123", "mount_path": "/data.csv"},
    {"type": "file", "file_id": "file_def456", "mount_path": "/config.json"},
    {"type": "file", "file_id": "file_ghi789", "mount_path": "/src/main.py"},
]
```